Claude Code Action is configured through two unified inputs, `prompt` and `claude_args`. They are aligned with the Claude Code SDK. The README of anthropics/claude-code-action lists them under "Simplified Configuration" and describes the configuration they provide as clean and powerful. The action brings Claude Code to GitHub pull requests and issues, where it answers questions and implements code changes.